**"Link your Claude organization" button: where the click goes**

"Link your Claude organization" is the button that you add to your product for Linked billing, the Claude Platform OAuth beta feature that bills Claude API requests to a customer's organization. Place it where customers manage billing or integrations. You can copy its HTML, colors and logo as provided. A click travels from the browser to your back end, and the back end then starts the approval with `auth.claude.com`.